Because the Claude API's advisor tool is in beta, a Go request that uses it goes through the SDK's beta namespace. The call is `client.Beta.Messages.New`, the parameters are an `anthropic.BetaMessageNewParams`, and the request opts in to the feature with one field:

```go
Betas: []anthropic.AnthropicBeta{anthropic.AnthropicBetaAdvisorTool2026_03_01},
```

The same request lists the advisor tool under `Tools`. The opt-in constant is `AnthropicBetaAdvisorTool2026_03_01`.